**No manual base64 step for binary files in `ant`**

Running a PDF through an encoder before sending it to the Claude API is unnecessary when the request goes through the `ant` CLI. If a stdin body or a structured flag value points at a binary file with an `@` path, for example `data: "@./scan.pdf"` in a document block, `ant` converts the bytes to base64 on its own. A developer who wants to decide the encoding rather than leave it to the automatic handling can write the path after a forcing prefix: base64 is selected with `@data://`, and text with `@file://`.